**Q: I set `DISABLE_TELEMETRY` and now the Claude Code advisor seems to be missing. Why would those be connected?**

The link is feature-flag fetching. The advisor, a deprecated tool that lets Claude consult a second model, needs a feature flag that Claude Code fetches from Anthropic. `DISABLE_TELEMETRY` is one of the variables that turn fetching off, so a session with it set doesn't have the flag. Claude Platform on AWS and Claude Models on Google Cloud (Anthropic managed) are exempt from this requirement.

To use the advisor on the Anthropic API without the flag, set this environment variable and restart Claude Code:

```
CLAUDE_CODE_ENABLE_DEPRECATED_ADVISOR=1
```

The variable requires Claude Code v2.1.353 or later, and it also keeps the advisor usable after it turns off in January 2027.